The owner of a bakery chain wants the staff's social channel in Slack to stay free of Claude for good. Her nephew Felix turns Claude off there, then deletes the channel's setup through the Claude Tag beta API, thinking that seals it.

Remove Slack Channel (`DELETE /v1/organizations/claude_tag/slack_channels/{id}`) is not a way to keep Claude out. The API refuses removal while `enabled` resolves to `true`, which is why Felix set it to `false` on the channel first. The removal then deletes the channel's own `enabled: false` along with its other settings. After that the channel inherits again, and Claude's next use of it can set it up anew with a new identifier. The `false` value only holds while the channel keeps it stored, so Felix should have left the channel set up with `enabled` at `false`.